Prompt caching, slimmer requests, bounded output and batching of unattended work are the savings that get ranked first after a Claude API application's token spend has been profiled, and trimming requests includes running a prompt-audit. A comparison of cost and performance across effort levels and model choices is added only when the developer provides an evaluation. This ranking is the second stage of a command in Anthropic's claude-api skill for Claude Code:

```
/claude-api cost-optimize
```